**`API_TIMEOUT_MS` alongside the first-byte deadline**

`API_TIMEOUT_MS`, Claude Code's request timeout, needs extra care once `CLAUDE_STREAM_FIRST_BYTE_TIMEOUT_MS` is in use with a Claude apps gateway. That second variable, available in Claude Code v2.1.307 or later on the developer's machine, is the first-byte deadline: it limits how long a streaming request's first attempt waits for response headers before a retry. With it set, keep `API_TIMEOUT_MS` well above the body idle timeout. If you don't, one unanswered re-send can end the turn with the "No response from API" error.